An operations director at a logistics firm wonders whether staff outside engineering will use an AI tool once it is handed to them, or wait to be told what to do. One data point comes from an Anthropic customer story dated August 17, 2026, about ABC Legal, a U.S.-based legal document delivery company. Its CTO, Brandon Fuller, rolled out Claude Enterprise to the company's 1,100 employees earlier in 2026. Teams in service of process, eFiling, appearance counsel operations, marketing, compliance, finance and more started building automations on their own, without being asked. Fuller credited the ease of use: "They saw the ease of use of connectors and tools, and suddenly we had people all over the organization automating the tasks that had always eaten up their day."